Two unfinished replies sit side by side in the logs of a greenhouse climate-control agent. In both, Claude asked a stronger model for advice and no advice followed. The developer wants to know whether one handler can cover both.

They need different follow-ups, chosen by `stop_reason`. The agent uses the advisor tool, a Messages API beta in which an executor model consults an advisor model, and an unanswered advisor `server_tool_use` block is a pending call.

* `"pause_turn"`: append the assistant message with its content unchanged, then send the request again with the same advisor tool and the `advisor-tool-2026-03-01` header. A request that enables Resumable Messages (beta) continues with its resumption token instead.
* `"tool_use"`: the executor also called one of the agent's own tools in that turn, such as a humidity sensor reader. Send the `tool_result` blocks as usual, and the pending advisor call runs at the start of that request.